Finding the build output of the Zoom Qt demo on Linux means looking in `src/bin/`, which holds `VideoSDKQtDemo`. Its neighbours under `src/` are `lib/` (SDK libraries), `include/` (SDK headers), `config.json` (session config) and `CMakeLists.txt` (build config for Qt6 or Qt5). One level up sits the run script `run_qt_demo.sh`. The partner-built Zoom plugin's SDK wrappers guide gives this layout for the project `videosdk-linux-qt-quickstart`.